**`gcloud kms keyrings create`: the first command for an EFS key**

`gcloud kms keyrings create` makes the Cloud KMS key ring that holds a platform's optional encryption key for Enterprise Frontier Safeguards (EFS, beta) on Google Cloud. The key itself comes second and names that ring with `--keyring`. It is created for encryption with HSM protection. Both commands take a `LOCATION`, which the platform picks to fit its data residency rules.

```bash
gcloud kms keyrings create KEY_RING \
  --project=KEY_PROJECT_ID --location=LOCATION

gcloud kms keys create KEY \
  --project=KEY_PROJECT_ID --keyring=KEY_RING --location=LOCATION \
  --purpose=encryption --protection-level=hsm
```